An operator who would like alerts delivered to an inbox has one task to finish ahead of time. The self-hosted Claude Managed Agents server needs email set up first. After that, the operator turns on the agent review feature in the console and chooses which agents it covers. The alerts in question are the email alerts from risk detection.